**Q: Surely a bank like Capitec mandated Claude Code from the top and made engineers switch?**

It went the other way. Once its AI guardrails were in place, Capitec let staff choose their own tools, according to Anthropic's case study on the South African bank. Engineers chose Claude Code, and many were asking for it before the bank rolled it out. Group CIO Andrew Baker said, "From a software development perspective, Anthropic was way ahead. The decision to use Claude wasn't even a decision." He also said, "We don't tell people what tool they should use. They just use it."